Ivan builds an internal dashboard whose buttons launch Claude Code in VS Code with a prefilled request. One button, which packs in a long stack trace, stops working, and when he checks the output log he sees fewer diagnostic lines than he remembers.

Both observations trace to Claude Code 2.1.333. Links of the form `vscode://anthropic.claude-code/open` now refuse prompts over 5,000 characters, so Ivan must shorten that button's prompt to 5,000 characters or fewer. The VS Code output log also changed: after start-up, it shows Claude Code's debug lines only at log level Debug. To see those lines while he investigates, Ivan sets the log level to Debug.